**We don't yet know how our departments will end up using Agent Skills. How should we scope the first batch so we don't paint ourselves into a corner?**

Keep each early Skill narrow, tied to one workflow. A Skill is a directory holding `SKILL.md` plus any bundled files, and for a sales group the first three might be `formatting-sales-reports`, `querying-pipeline-data`, and `updating-crm-records`. Each name describes one job. Avoid opening with broad, multipurpose Skills.

You don't need the final structure now. Consolidation comes later: once patterns show up across the organization, related Skills get combined into role-based bundles. In the sales example, those three could become `sales-operations`, provided evaluations confirm that the merged Skill performs equivalently to the ones it replaces.